One long-lived virtual machine hosts everything for an auction house's lot-entry agent: the catalog program, a browser with saved logins, a mounted shared drive, and the Python script that calls the Claude API. Each morning's job reuses it.

That layout needs to change before the beta computer toolset, available in the Claude Python and TypeScript SDKs, runs on anything other than a throwaway machine. On-screen content can attempt to steer Claude into actions with real effects, so the desktop has to be isolated. Each session gets a dedicated container or VM with minimal privileges. It holds no credentials, has no host mounts, and has only the applications the task needs installed, which here means the catalog program. The code that calls the API runs outside that container or VM, so the Python script moves out. The SDK doesn't set up this isolation; it is part of the auction house's deployment.